Databases are handled by four tools in one Claude Marketplace supply chain integration: `create_database`, `rename_database`, `list_databases` and `list_database_templates`. Eight more cover files and folders, namely `copy_file`, `delete_file`, `list_files`, `move_file`, `read_file`, `share_file`, `delete_folder` and `share_folder`. The integration that exposes these twelve tools to Claude is Optilogic.